**Q: What goes in the rating box on Page 1 of an initiating-coverage report?**

Six items. The report template of the initiating-coverage skill, in the equity-research plugin of Anthropic's anthropics/financial-services repository, places the box in the top left corner of the Page 1 Investment Update and gives this layout:

```
Rating:             [OUTPERFORM / NEUTRAL / UNDERWEIGHT / etc.]
Price ([Date]):     $[XX.XX]
Target Price:       $[XX.XX]
52-Week Range:      $[XX.XX] - $[XX.XX]
Market Cap:         $[XX.X]B
Enterprise Value:   $[XX.X]B
```

The rating labels shown are examples, since the list ends in "etc." Price carries the date it refers to. Market Cap and Enterprise Value are written in billions of dollars, marked by the trailing B, while the price, target price and 52-week range are plain dollar amounts.